**No quick fix for the failed switch: put the previous token back**

Some failures take time to solve. If a Docker Compose token switch on a Claude Enterprise MCP tunnel fails that way, return the old connect token to disk, because the client still serving reads the stored token on restart. Fetch it from your secrets manager, where it must be saved before the switch overwrites it and kept until revocation. Type it at this prompt, from the deployment directory:

```bash
(
  sudo -v && printf 'Connect token: ' && read -rs TOKEN; echo
  [ -n "$TOKEN" ] && printf %s "$TOKEN" |
    sudo install -m 0400 -o 65532 -g 65532 /dev/stdin data/connect-token &&
    sudo ls -l data/connect-token
)
```

This is the same command as in **Store the new token**.